# Worked Example: Restoring a Deprecated MCP Feature

SEP-2596 (created 2026-04-17) gives individual features of the Model Context Protocol (MCP) specification a lifecycle apart from the document's revisions. It defines the states Active, Deprecated and Removed, the criteria and procedure for changing state, the documentation due at each transition, and a minimum window between deprecation and removal. This example follows a hypothetical feature, X, through a reversal.

**Step 1: deprecation.** A SEP proposes deprecating X and reaches Final, which for a SEP means its status has advanced under the SEP guidelines. X becomes Deprecated when revision A, which carries the change, is released as Current. The minimum window, at least twelve months, counts from that release.

**Step 2: circumstances change.** Maintainers want to keep X. A Deprecated feature MAY be restored to Active, and doing so takes a new SEP that supersedes the deprecation SEP and documents what changed. The approval path is the same one that deprecation follows.

**Step 3: a new revision.** Revision B is released with X Active again. Revision A is now Final in the word's other sense: a revision is Final once a later one supersedes it.

**Step 4: a second deprecation.** Later, another SEP deprecates X, taking effect in revision C.

**Question.** Do the months X spent Deprecated after revision A count toward the window?

**Answer.** They do not. The minimum deprecation window is measured afresh from revision C, where the new deprecation takes effect. SDK authors and implementers therefore get a full window again, which fits the policy's goal of a predictable timeline for planning migrations.